**Who decides whether HIPAA or zero data retention allows MCP skills on a cloud provider?**

The administrator does. An Anthropic organization's compliance settings, including HIPAA and zero data retention, go unchecked by Claude Code when it runs on a cloud provider like Microsoft Foundry or Claude Platform on AWS. They can't be relied on to hold back skills from Model Context Protocol (MCP) servers there. The judgment about whether those requirements permit MCP skills should come first, and only afterward the managed setting that enables them: `disableDirectMcpSkills` set to `false`.